"We never turned thinking on, so won't this switch it on?" The question comes from a developer whose vending machine restocking planner calls `claude-fable-5-1` with no `thinking` parameter, yet has hit the Claude API error about a thinking block "bound to a different conversation".

Thinking was already active. Claude models with preserved thinking, `claude-fable-5-1` among them, think adaptively by default, so writing out the parameter changes nothing beyond the drop behavior:

```json
{
  "thinking": {
    "type": "adaptive",
    "block_binding": {
      "prefix_mismatch_behavior": "drop_block"
    }
  }
}
```

The request also needs the beta header `anthropic-beta: thinking-binding-controls-2026-08-01`, and both go on every later request in the conversation. The drop itself can raise costs and affect quality and latency. Omitting the parameter differs from turning thinking off: requests that turn it off, or histories with a secret, personal data or injected text removed, need the thinking removed by hand.